**What Claude Code hooks are**

A hook in Claude Code is something the user defines once and Claude Code then runs automatically at a specific point in its lifecycle. Five kinds exist: a shell command, an HTTP endpoint, an MCP tool call, an LLM prompt, or a subagent. Hooks run in the terminal, in IDE extensions, in the Desktop app, and in cloud sessions.

Three parts work together. The *event* is the moment in the session, the *matcher* narrows which occurrences count, and the *handler* is the thing that runs. Once an event fires and a matcher matches, Claude Code hands the handler JSON context describing the event. A command hook reads that JSON from stdin, while an HTTP hook receives it as the body of a POST request. The handler can inspect the input, take action, and optionally return a decision.

Events recur at three cadences:

- **Per session:** `SessionStart` and `SessionEnd`.
- **Per turn:** `UserPromptSubmit`, `Stop`, `StopFailure`, and `Interrupt`.
- **Per tool call inside the agentic loop:** `PreToolUse` and `PostToolUse`. Calls to `EndConversation` are the exception, because they skip both events.

Plugins have one more option. A plugin can register hooks as JavaScript functions that Claude Code calls inside its own process, and those functions can draw in the interface in addition to acting on events. A plugin built this way is called a mod. Shell command, HTTP, MCP tool, prompt, and subagent hooks keep working alongside mods.